**The `HttpResponse` from a Claude API file download is sitting in my C# code. Can I pipe its bytes somewhere, and does the destination have to be a file?**

Any .NET `Stream` works as the destination, and a file is just one option. With the Anthropic C# SDK the job takes two steps: call `ReadAsStream()` on the binary response to get a readable stream, then use `CopyToAsync` to copy it into the target. This version writes to disk:

```csharp
using System.IO;
using Anthropic;
using Anthropic.Models.Files;

AnthropicClient client = new();

FileDownloadParams parameters = new() { FileID = "file_011CNha8iCJcU1wXNR6q4V8w" };
var path = "/home/user/downloads/summary.pdf";

using var response = await client.Files.Download(parameters);
using var contentStream = await response.ReadAsStream();
using var fileStream = File.Open(path, FileMode.Create);
await contentStream.CopyToAsync(fileStream);
```

To send the content elsewhere, pass a different `Stream` to `CopyToAsync` in place of `fileStream`.